**`OpenTelemetryRequestOptions.conversationId` in the Anthropic Java SDK**

`conversationId(...)` on the `OpenTelemetryRequestOptions` builder sets an OpenTelemetry conversation ID for a single call. The built object goes into `RequestOptions` through its `.openTelemetry(...)` method, and the `RequestOptions` object is passed as the second argument of `client.messages().create`. In this Anthropic Java SDK example, `params` holds the message parameters and the ID is `conv_42`.

```java
var message = client.messages().create(params, RequestOptions.builder()
    .openTelemetry(OpenTelemetryRequestOptions.builder().conversationId("conv_42").build())
    .build());
```